**Q: I'm writing error handling for credentials on the Claude API beta. Am I right that the "too many credentials" error can only come back when I create one?**

Yes. The code is `credential_limit_exceeded`, and the Claude API beta reference says of it, "Only a create returns this." It means the Bundle, the object that holds the credentials, already has as many of them as it can. You need to handle it on the path that creates a credential, and other credential requests will not return it.

The HTTP status is 400. The details object is `BetaCredentialLimitExceededErrorDetails`, which has a single field:

```json
{ "error_code": "credential_limit_exceeded" }
```